**Design note: managed settings for hooks and workflows in Claude Code**

*Aim.* An administrator wants developers' Claude Code sessions to run only the organization's hooks and to have no dynamic workflows, the multi-agent workflows that Claude writes.

*Proposed `managed-settings.json`.*

```json
{
  "disableWorkflows": true,
  "allowManagedHooksOnly": true
}
```

*Why `disableWorkflows`.* Claude Code has two workflow keys with different audiences. `enableWorkflows` is the personal one, for switching workflows on or off for yourself. `disableWorkflows` is meant for everyone the settings reach, so it is the key for an organization-wide block. It covers the bundled workflow commands as well as dynamic workflows. Its default is `false`, and returning to `false` later equals removing the key: `enableWorkflows` and each plan's default decide again.

*Why `allowManagedHooksOnly`.* The `hooks` setting runs commands, prompts, agents, HTTP requests, or MCP tools at lifecycle points such as session start or before a tool call. It is allowed in every settings file, and hooks from user, project, local, and managed settings merge. Deploying managed hooks therefore adds to developers' hooks without displacing them. `allowManagedHooksOnly` blocks user, project, and local hooks, while managed hooks, Agent SDK hooks, and hooks from plugins that managed settings force-enable still run.

*Side effect to announce.* `allowManagedHooksOnly` also narrows `statusLine` (the custom status line) and `fileSuggestion` (the custom `@` autocomplete command) to managed settings. The same narrowing happens under `--safe-mode`, or when `disableAllHooks` resolves to `true` outside managed settings after precedence. This file sets neither `statusLine` nor `fileSuggestion`, so developers lose their status line and get the built-in file suggestion, with no warning shown.